**Spaces are valid in HTTP headers, so surely `" padded "` can be sent as plain text in an MCP parameter header?**

Space is a permitted header character, but position matters. HTTP parsers typically trim whitespace from the start and end of a header value, so the padding would be lost. For that reason SEP-2243, MCP's Final proposal on Streamable HTTP headers (created 2026-02-04), says clients MUST Base64-encode any parameter value that begins or ends with a space (0x20) or a horizontal tab (0x09) before mirroring it into an `Mcp-Param-{Name}` header.

Your value `" padded "` is therefore sent like this:

```http
Mcp-Param-Text: =?base64?IHBhZGRlZCA=?=
```

The SEP preserves the design as accepted, and the current MCP specification is the authority on present requirements.